A balance sheet, A/R aging, sales summaries and a product and service list are the subjects named by six tools that share the `qbo_accounting_` prefix. The balance sheet tool is `qbo_accounting_get_balance_sheet`. A/R aging comes in two forms, `qbo_accounting_get_ar_aging_summary` and `qbo_accounting_get_ar_aging_detail`. Sales are covered by `qbo_accounting_get_sales_by_customer_summary` and `qbo_accounting_get_sales_by_product_summary`, and the last tool is `qbo_accounting_get_product_service_list`. They are listed for "[Retiring] Intuit QuickBooks", a Claude connector leaving the directory on Dec 22, 2026.